"AI-powered accounting" is the short description attached to one of the plugins in the Claude marketplace, and it is the phrase to look for when browsing there for a finance tool aimed at early-stage tech startups. The plugin that carries this description is called QuickStart. Its marketplace page is found at the address claude.com/marketplace/plugins/quickstart.